A setup token in a Claude Enterprise MCP tunnel install means that `tunnel-gateway`, the image that runs the setup component, needs the certificate authority (CA) of a TLS-intercepting forward proxy. That holds whether you exempt the tunnel client or inspect all connections. Only the second choice adds `tunnel-client` to the list. If the setup component created the CA of a running install, keep to this rule after you revoke the token, because a later setup run can fail without the forward proxy's CA.